The LogRocket plugin for Claude Code is used by asking Claude about LogRocket data in a natural way. Its marketplace listing suggests prompts to try, including "Find sessions where users hit errors on the checkout page in the last 24 hours", "What are the top issues affecting users this week?" and "Show me sessions with rage clicks on the signup form".